Usage credits are part of billing and usage management in Claude Enterprise. Administrators have three tasks connected to them: buying usage credits, tracking those credits, and reviewing requests from members of the organization who ask for more. A member who wants additional usage credits can therefore make a request, and an administrator reviews it.